Files identified as `claude_gen_file_...` cannot be deleted on their own through the Claude Compliance API. These IDs appear in a chat message's `generated_files` array, alongside IDs of the `claude_file_...` form. Their content and metadata can be read from the generated-file endpoints (`/v1/compliance/apps/chats/generated-files/*`), and the file endpoints (`/v1/compliance/apps/chats/files/*`) reject them with `Invalid claude_file_id format`.